**Q: Planning spend for LLM vulnerability scanning. My instinct is to fund the follow-up work before buying more scans. Sound right?**

That matches Anthropic's advice. Its guide "Using LLMs to secure source code" (May 27, 2026) warns that a first scan will surface more findings than you would expect, and that most of them will require verification and triage. Verification means independently confirming which findings are actually exploitable, and triage means deduplicating them, assigning severity and prioritizing fixes. The guide's instruction is direct: "Budget for the pipeline after the scan before you budget for more scanning." Its main takeaway is that the bottleneck has shifted from discovery to verification, triage and patching.